Before running a vulnerability scan in Claude Code, enter `python3 --version` in your shell and make sure it reports 3.9 or higher. That check covers a prerequisite of the Claude Security plugin, which expects Python on the `PATH` as `python3`. Its tooling uses nothing beyond Python's standard library. The operating system can be any of three: Windows, macOS, or Linux.